Fixing one mistake in your subagent definitions and then meeting a different error on the next `claude` run is expected, because Claude Code reports only the earliest failing check. Parsing comes first: broken JSON, either inline text opening with `{` or file contents, yields a single `invalid JSON:` line with the parser's message. Schema mismatches against CLI-defined subagents come next, a line apiece. Names come last, with `<name>: agent names must not start with '-'`. All of these print beneath `Error: Invalid --agents configuration:`, the error for a bad `--agents` value.